**A long command that outlives the helper's turn**

Oskar develops on Windows and has Claude Code delegate a lengthy build to a helper while he works on documentation. The helper's turn ends, but the build is still running. He starts checking the process by hand, unsure whether anything will notice when it stops.

Claude Code handles this for background subagents, which are delegated assistants that run concurrently with the main conversation. A background subagent can leave a background Bash or PowerShell command running past the end of its turn, so the still-running build is expected. When that command ends, Claude Code sends the subagent a notification. Oskar doesn't need to watch the process himself to tell the subagent that the build is over.